**Reviewing Instead of Writing: YMCA South Australia's Risk Assessment Skill**

YMCA South Australia, a nonprofit social enterprise with more than 65 locations, uses Claude through Claude for Nonprofits and has built more than 20 custom skills that encode its organizational knowledge, brand standards, and operational procedures. One of these skills supports Children's Services, where each site has a handful of risk assessments that must meet specific legislative criteria and also reflect the physical location.

As IT Manager Regan Marshall described it in Anthropic's case study, the skill reads a draft risk assessment, compares it to the legislation, and determines whether the controls are specific enough to that site. Its output is a set of coaching questions that address the gaps. Marshall considered this division of labor important: Claude was not producing the assessment but reviewing one and coaching the site director on what to fix. The director still has to do all the work.

Marshall called "the reframing of the task from writing a risk assessment with AI to writing feedback on a risk assessment" a significant moment, and added, "It shifted my perspective on making AI work more human-focused rather than result-focused."

Custom skills also feature in the organization's plans. The case study lists three near-term priorities. One is expanding custom skills for structured site autonomy, an emerging use in which center managers develop rough program ideas into well-structured proposals without involving corporate services at the ideation stage. The other two are widening adoption through phased change management and packaging AI tools so that any staff member can access them.